**"Concurrency reviewer": defined once, spawned several times**

"Concurrency reviewer" is an example read-only agent for Claude Managed Agents (beta) that runs on `claude-sonnet-5-6` and looks for race conditions, deadlocks, lost updates and retry/idempotency bugs. It is created a single time and placed on the coordinator's roster, the list of agents available for delegation. The coordinator may then spawn it many times, and every spawn runs in its own thread, a context-isolated event stream with a separate conversation history. Its `description` ends with "Spawn several on the same change for independent reviews." Sending one review brief to those threads yields independent passes with no extra agent definitions.